# Troubleshooting: A Plugin Setting Parses to the Wrong Value

When a bash script reads the YAML frontmatter of a Claude Code plugin's `.claude/plugin-name.local.md` file and gets an unexpected result, the parsing guide in the plugin-dev toolkit's plugin-settings skill (anthropics/claude-plugins-official) offers these techniques.

**Symptom: it is unclear what the script extracted.** Turn on debug tracing with `set -x`, and echo both the frontmatter and the parsed values to stderr:

```bash
#!/bin/bash
set -x  # Enable debug tracing

FILE=".claude/my-plugin.local.md"

if [[ -f "$FILE" ]]; then
  FRONTMATTER=$(sed -n '/^---$/,/^---$/{ /^---$/d; p; }' "$FILE")
  echo "Frontmatter:" >&2
  echo "$FRONTMATTER" >&2

  ENABLED=$(echo "$FRONTMATTER" | grep '^enabled:' | sed 's/enabled: *//')
  echo "Enabled: $ENABLED" >&2
fi
```

**Symptom: a boolean holds something odd.** Print a warning whenever `enabled` is neither `true` nor `false`:

```bash
if [[ "$ENABLED" != "true" ]] && [[ "$ENABLED" != "false" ]]; then
  echo "⚠️  Unexpected enabled value: $ENABLED" >&2
fi
```

**Symptom: the value is blank or reads `null`.** The field may be absent, or written as `field1:`, `field2: ""` or `field3: null`. Test with `[[ -z "$VALUE" ]] || [[ "$VALUE" == "null" ]]` and assign a default when the test succeeds.

**Symptom: a field with a fixed set of choices accepts a typo.** Name the permitted values in a `case` statement and fail on the rest. The guide's example allows `strict`, `standard` and `lenient` for `mode`, and its `*)` branch reports to stderr and exits:

```bash
case "$MODE" in
  strict|standard|lenient)
    # Valid mode
    ;;
  *)
    echo "Invalid mode: $MODE (must be strict, standard, or lenient)" >&2
    exit 1
    ;;
esac
```